**My chunks are clean and a sensible size, and the text itself is unchanged. So chunking can't be what's hurting my RAG search results, right?**

It can be. Standard chunking keeps the words but drops their surroundings. After you break a source document into pieces for a vector database, an individual piece carries no record of where it came from or how it relates to the rest of that document. That missing information can lower retrieval accuracy in a RAG (retrieval-augmented generation) pipeline, however tidy the chunks look. Contextual retrieval is the technique aimed at this gap: before indexing, you ask Claude to write a brief snippet that places each chunk within its source document, and you attach that snippet to the chunk.